"Bug report email not found" is the message that the email-agent demo's bug-forwarding action returns, with `success: false`, when the id it was given matches no email. That early return happens ahead of the AI analysis, the send and the labeling. In this TypeScript example, `forward_bugs_to_engineering` (a one-click action template in anthropics/claude-agent-sdk-demos), the lookup being guarded is a one-email fetch on the handler's `ActionContext`: `context.emailAPI.getEmailById`.

```typescript
const email = await context.emailAPI.getEmailById(emailId);
if (!email) {
  return { success: false, message: "Bug report email not found" };
}
```